**`dimColor` and `backgroundColor` on a Claude Code mod's `Text` element**

`dimColor` and `backgroundColor` are two style props of `Text`, the element with which a Claude Code mod draws a string it styles itself. Setting `dimColor` to `true` draws the text in gray. `backgroundColor` paints behind the string, and the fill is only as wide as the text. Both appear in this JavaScript:

```javascript
Text({ dimColor: true, children: ['dimColor'] })
Text({ backgroundColor: 'blue', children: ["backgroundColor: 'blue'"] })
```